A support chat opens at a scheduled hour, carries a system prompt so large that writing it to a cold cache is noticeably slow, and has customers watching for the first word. That case meets every requirement for paying a cache write early: visible latency, a big shared prefix, and a gap before traffic. Remove any one of them, for instance by making it an unattended background job, and the case fails. The technique being judged is Claude API prompt cache pre-warming, sent with `max_tokens: 0`.